**Replacing hand-grading with a model's verdict**

Every Friday, Tobias reads his HR chatbot's replies beside a spreadsheet of approved answers and ticks each one by hand. The end-to-end evaluation in the Claude Cookbook guide "Retrieval augmented generation" (July 2, 2024) automates that chore with an LLM judge, a model that grades answers.

The judge compares each Generated Answer, the pipeline's output, with the Correct Answer, the reference. It puts its reasoning in `<explanation>` tags and its verdict in `<is_correct>true</is_correct>` or `<is_correct>false</is_correct>`, with both wrapped in `<content>` tags. In the recorded run, Claude 3.5 Sonnet judged answers written by Claude 3 Haiku and returned verdicts such as this one:

```xml
<content>
<explanation>The Generated Answer is exactly identical to the Correct Answer, stating that Anthropic's IPv6 address range is 2607:6bc0::/48. There are no differences in wording or substance, and all critical information is present.</explanation>
<is_correct>true</is_correct>
</content>
```

Tobias can tally the verdicts and read explanations only for the failures.